Choosing how a Zoom integration authenticates comes down to its use case. An app that works on behalf of a user who has authorized it uses OAuth 2.0. Automation running on a server, where no user interacts, uses Server-to-Server OAuth. Code built on Zoom's Meeting SDK or Video SDK authenticates with an SDK JWT. This three-way mapping comes from `skills/general/references/authentication.md` in the partner-built Zoom plugin for Claude, published in Anthropic's knowledge-work-plugins repository on GitHub.